**Q: Customer names in my processor never quite agree with my books. When invoice-chase checks for recent payments, how does it decide two records are the same person? And does Airwallex work that way too?**

The invoice-chase skill in Anthropic's Small Business plugin matches on email wherever both the ledger and the processor or storefront expose one. Otherwise it matches on name and marks the row "name match only — verify". Its reasoning is that name forms routinely differ between processor and ledger records, while email is the stable key. Airwallex is checked differently, through the invoice's own `payment_status`, in one list call with no date window. An Airwallex invoice reading `PAID` while the ledger still carries the balance is flagged "possibly paid — verify."